AdWhispr Ads, a Claude plugin that launches campaigns on Google, TikTok, and Meta from chat, has tools for ad accounts and for campaigns. The account tools include `connect_ad_account`, `list_ad_accounts`, and `get_account_performance`. Among the campaign tools are `launch_campaign`, `launch_search_campaign`, `launch_pmax_campaign`, `launch_meta_ad`, `launch_tiktok_campaign`, `clone_tiktok_ad`, `launch_cloned_ad`, `list_campaigns`, and `pause_campaign`.